**Four kinds of work in Claude for Word**

Claude for Word is the add-in that brings Claude into Microsoft Word, and it is generally available on Pro, Max, Team, and Enterprise plans. Anthropic groups its example prompts for the add-in into four use cases: legal contract review, finance memo drafting, document QA and consistency, and general document editing.

*Legal contract review* covers reviewing and revising contracts. A reviewer can begin with "Summarize the key commercial terms: parties, term, governing law, and anything off-market," then continue with "Flag provisions that deviate from standard market position, ranked by severity."

*Finance memo drafting* builds out investment memos and finance writeups. One prompt produces prose: "Draft the Investment Thesis section with three points, pulling the numbers from the uploaded 10-K." Another fills in figures: "Populate the summary table with revenue, gross margin, and FCF for the last three years." FCF stands for free cash flow.

*Document QA and consistency* checks a document against itself. Claude can be asked to flag inconsistent defined terms and broken cross-references, to look for gaps in the numbering scheme, and to report whether one party appears under different names anywhere in the text.

*General document editing* tightens or restructures prose. "Tighten section 4 and drop the passive voice" targets style in a single section, while "Rewrite this for a non-technical audience" changes the text to suit a different reader.

Limits apply across all four. Claude for Word is not recommended as a replacement for legal or financial judgment, for final client deliverables without human review, or for litigation filings and audit-critical documents without verification.